**File opening in Claude Desktop: refused Windows types**

File opening in Claude Desktop was changed in v5.1231.0 (2026-11-10) to refuse Windows file types that install or apply something at a double click. The refused set covered .msix and .appx, together with their bundles and encrypted forms, as well as .msu, .ppkg, .xbap, .gadget and .sct. Themes, styles and troubleshooter packs were refused too.